**Q: New to this, sorry. How would I tell whether people are using our AI tool, and whether they even like it?**

Those are two separate measurements in Anthropic's Enterprise AI Transformation Guide. Usage falls under adoption metrics, which track how many users engage with AI tools and how frequently they use them. The guide's examples are daily active users, feature utilization rates and session frequency across different departments. Whether people like the tool falls under satisfaction scores, which capture user experience and identify areas needing improvement. For these, the guide lists Net Promoter Scores (NPS), task difficulty ratings and willingness to recommend the tool to colleagues. Adoption and satisfaction are two of the four dimensions that pilot metrics typically span; efficiency and quality are the other two.